A junior attorney at a hotel group keeps seeing confidentiality agreements with small oddities: an unexpected choice of law, a duty to report possible leaks, nothing about keeping backup copies. He wants a consistent way to sort them.

Anthropic's legal plugin handles these through its `triage-nda` skill, where Claude rates an NDA (non-disclosure agreement) YELLOW, for counsel review, if it has such issues but is not fundamentally problematic. Among the YELLOW triggers are:

- Governing law in an acceptable but non-preferred jurisdiction.
- Minor asymmetry in a mutual NDA, such as one party having slightly broader permitted disclosures.
- Marking requirements that are present but workable.
- A return and destruction clause without an explicit retention exception, which the skill says is likely implied but should be added.
- Unusual but non-harmful provisions, such as an obligation to notify of a potential breach.

A single trigger is enough for YELLOW.